Native OpenTelemetry tracing arrived in the Anthropic TypeScript SDK client with version 0.134.0 on 2026-10-14. If an app registers a global tracer provider, the upgraded SDK creates spans with that provider, and the spans are exported with the rest of the app's traces. Requests also get trace context headers from the global propagator. To turn the feature off, pass this option to the client:

```ts
openTelemetry: false
```

Alternatively, set this environment variable:

```sh
ANTHROPIC_OPEN_TELEMETRY=false
```